**How did Impel get a lighter model to answer Salesforce questions well?**

A stronger model did the mapping first. Benjy Kest, Chief of Staff at the automotive AI company Impel, pointed Claude Fable at Salesforce and had it map every object, field and relationship into a reusable skill that lighter models can reference. For a quick Salesforce question he now uses Sonnet, because that is a lightweight one-off task. Speaking in Anthropic's case study, Kest said of Sonnet: "It references the skill Fable made and performs almost five times better, and the reliability is almost 100% at this point." Both figures are Kest's own assessment, and they apply to Sonnet handling his quick Salesforce questions with the Fable-made skill available.